**Q: I switch between Claude and Cursor all day, and I've heard Zacks Connect AI works with both because it's built on MCP. Is that right, and what data does it bring in?**

Yes, according to the Zacks Data listing in the Claude marketplace. That listing describes Zacks Connect AI as a Model Context Protocol (MCP) server, and it names Claude, ChatGPT and Cursor as agents the server plugs into, along with "other MCP-compatible agents." So both of your tools are on the named list.

As for content, the listing names four kinds of data from Zacks Investment Research that the server supplies: the Zacks Rank, estimates, fundamentals and market news.